**Review comments on a Python pull request: "Hand-written loop for the Claude research agent"**

The submitted code, where `send` and `run_tools` are the author's own helpers and `send` sets `pause_after_compaction`:

```python
response = send(messages)
while response.stop_reason == "tool_use":
    messages.append({"role": "assistant", "content": text_only(response)})
    messages.append({"role": "user", "content": run_tools(response)})
    response = send(messages)
```

**On the motivation.** The description lists three reasons for skipping the SDK tool runner (beta), which automates this loop. Two are mistaken. The runner doesn't need Pydantic, because `@beta_tool` accepts raw JSON Schema, and its final response is simply the last message yielded. The third reason, our custom transport, is valid: it is control that the runner does not expose. The manual loop stays.

**On `text_only`.** It discards the `tool_use` blocks. Append the full `response.content`.

**On the condition.** A manual loop also continues at `pause_turn`. Because this request sets `pause_after_compaction`, `compaction` has to continue it as well. Both kinds of turn are appended whole, and neither runs tools.

**On `run_tools`.** Please confirm that each `tool_result` it builds includes the matching `tool_use_id`.

Suggested version:

```python
for _ in range(30):  # bound the loop, including pause_turn resumes
    response = send(messages)
    if response.stop_reason not in ("tool_use", "pause_turn", "compaction"):
        break
    messages.append({"role": "assistant", "content": response.content})
    if response.stop_reason == "tool_use":
        messages.append({"role": "user", "content": run_tools(response)})
else:
    raise RuntimeError("loop limit reached")
```